**Deleting a credential from a Claude Tag Bundle invalidates the token itself, right?**

It doesn't. Deleting a Bundle credential ends the access that the credential gave Claude, and that takes effect within about a minute. The token, password, or key remains valid at the outside service that issued it.

If your goal is only to stop Claude from calling that service with the credential, deleting it through the Claude Tag API (beta, Claude Enterprise organizations only) does the job. If the secret leaked, take a second step and revoke it at the service too, because it still works there for whoever has it. Deletion can't be undone, and a read-only credential has to be deleted in claude.ai instead of through the API.